A law school clinic that has already finished setup may need to alter only one setting, for instance a practice-area template or a semester rollover. Repeating the full cold-start setup interview or opening the YAML by hand is not required for that. Anthropic's legal-clinic plugin, found in the anthropics/claude-for-legal repository on GitHub, handles such edits through its customize skill, invoked by typing `/legal-clinic:customize`. Professors are its usual users, though students sometimes run it as well.